**Which field controls what when detaching: `safeguards_storage` or `transcripts_storage`?**

*Trying to build a mental model of the two Admin API settings before I change a production workspace.*

Setting `safeguards_storage` to type `internal` has the larger effect: the workspace leaves Enterprise Frontier Safeguards (EFS, in beta). From the moment the change takes effect, the workspace's new Sealed Safety Data goes to Anthropic-managed storage. The exception is a workspace that returns to Legacy Zero Data Retention (Legacy ZDR).

Transcripts and Safety Case files are the reason to check the second field. Your customer-owned bucket receives no more of them from that workspace once `safeguards_storage` and `transcripts_storage` are both `internal`. Set every field that names your bucket, either one alone or both together in a single request.